Remote session endpoints in the Compliance API, which serve sessions that run in the cloud, count against the shared limit of 600 requests per minute per parent organization and against a second request budget keyed to that same parent. A remote session list request with `order_by=updated_at` that the shared limit lets through is also counted against a lower limit for that order. Local session endpoints, for sessions that run on users' machines, count only against the shared limit.